# From web search to final answer, span by span

In one example trace, a question gets answered with a web search run by the Claude API and a custom `get_weather` tool run by the Anthropic SDK's Messages tool runner. The search happens mid-request, so OpenTelemetry shows `anthropic.tool_use web_search` with an `anthropic.model_request` span on either side. Asking for `get_weather` in the later of those model requests closes the first API request. The tool runner then sends the result in a new request, where one more model request gives the final answer. Each API request's steps nest under its own `anthropic.messages.create` server span.